**`forceLoginGatewayUrl` and Claude Desktop's Code tab**

`forceLoginGatewayUrl` names a gateway, and Claude Code 2.1.300 (October 14, 2026) changed how Claude Desktop's Code tab responds to it. When the value names an Anthropic-operated gateway that serves the session's hostname, the Code tab applies managed settings. One requirement comes with the change: that gateway must be reachable at start.